A property manager's app answers tenant questions from two plain-text documents, the house rules and the parking guide. A tenant asks about guests and overnight parking, and the answer draws on both. The developer has been searching each document for the quoted words to work out where they came from.

Citations in the Claude API already report this. Every citation carries a `document_index`, which identifies the quoted document by the order in which the documents were sent. The first is 0 and the second is 1. With the house rules first, a quote about guests has index 0 and a quote about parking has index 1. A Python list in the same order maps them:

```python
documents = [house_rules, parking_guide]
quoted_document = documents[citation["document_index"]]
```

Reordering the documents in the request changes the indexes. Both document blocks need `"citations": {"enabled": True}`, since mixing enabled and disabled blocks returns an error.